**Why log rotation must skip the agentpolicy ledger**

Losing part of one file can cancel stops and wipe workspaces in the openshell-policy reference of anthropics/claude-quickstarts. A stop recorded in the part that went is no longer in force, and every OpenShell sandbox whose record went gets replaced at its next work item, `/workspace` included. That happens because the file is the live state from which agentpolicy learns its stops, its breaker counts, which proposals were decided and which sandboxes it created. Operators are told to back it up and ship copies, and never to rotate, truncate or move it. The file is the ledger, `state/ledger.jsonl`.